`skipLibCheck: false` is the TypeScript setting with which ecosystem test projects of the Anthropic SDK for TypeScript type-check. These small projects, found under `ecosystem-tests/` in the anthropics/anthropic-sdk-typescript repository, install `@anthropic-ai/sdk` from an `npm pack` tarball. Setting the option to `false` means that the SDK's published types are checked too, along with the project's own code.